The Message Batches API on Claude Platform handles an unreachable customer-managed encryption key (CMEK) by retrying for you. When requests in a batch fail because Anthropic can't reach the key, for example during an outage of your key management service, the API retries them until one of two things happens: the key becomes available or the batch expires.